**Test plan: acceptance checks for an automated channel setup step**

*System under test.* A provisioning service creates a Slack channel for each new project and then calls the Claude Tag API to store that project's instructions for Claude, so nobody configures channels by hand. Claude Tag is Claude working as a teammate in Slack. The API is in beta, and the tests must run in a Claude Enterprise organization, the only kind with access.

*Input.* A channel that has never been set up, with `instructions` as the only setting sent.

**Check 1: the stored ID.** The service must save the `id` from the response, for example `slch_011CZkZmRt4vNq8sHbYw2KdX`. Fail the test if it saves Slack's channel ID as the handle for later changes to Claude Tag settings.

**Check 2: untouched settings.** Expect `null` for `reply_mode`, `guest_policy`, `environment_id`, `model` and `enabled`, in `settings` and again in `sources`.

**Check 3: origin of the instructions.** The channel should name itself:

```json
"instructions": [
  {
    "type": "slack_channel",
    "slack_channel_id": "slch_011CZkZmRt4vNq8sHbYw2KdX"
  }
]
```

That list appears under `sources`.

**Check 4: Slack membership.** Don't assert that Claude has joined the channel. Setup creates the API ID and saves settings, and it doesn't add Claude to the channel in Slack.

*Out of scope.* These checks cover stored values and say nothing about effective behavior. A channel inherits from its workspace, which inherits from the organization's Slack defaults in claude.ai. Each setting follows its own inheritance rule, so tests of inherited behavior need a separate case per setting.